**Stopping a tool call from Python code**

To stop a tool call in the Claude Agent SDK for Python based on your own check, use the return value of a `PreToolUse` hook, an async function the Claude Code application invokes when you run `ClaudeSDKClient`. Returning `{}` means the hook is not blocking anything. A refusal is a dict that names the event, states a reason and sets the decision, all inside `hookSpecificOutput`, with `permissionDecision` equal to `"deny"`.

```python
# Not blocking
return {}

# Blocking
return {
    "hookSpecificOutput": {
        "hookEventName": "PreToolUse",
        "permissionDecision": "deny",
        "permissionDecisionReason": f"Command contains invalid pattern: {pattern}",
    }
}
```

In the reason string, `pattern` is the text that the hook found in the command.